# Pre-launch checklist: shipping live agent text with Claude Managed Agents

Work through these checks before releasing a client that uses event deltas, the Claude Managed Agents feature that previews an agent's response text while the model is generating it.

**Release status.** Event deltas are in beta under the beta header `managed-agents-2026-04-01`. The beta covers four platforms: the Claude API, Amazon Bedrock, Claude Platform on AWS, and Claude Models on Google Cloud (Anthropic managed).

**Data retention.** The feature is not eligible for Zero Data Retention (ZDR). The one exception is self-hosted Managed Agents under Legacy ZDR. A session is a stateful resource, so its transcript stays until you delete it.

**Every connection asks for previews.** The opt-in applies to one stream connection at a time. Confirm that each connection that needs previews sends the `event_deltas[]` query parameter, once per event type.

**Only valid values are sent.** The parameter takes `agent.message` and `agent.thinking`. A request fails with a 400 error if it names anything else or carries more than 100 values.

**The right endpoint is open.** Two endpoints accept the parameter:

- `GET /v1/sessions/{session_id}/events/stream` is the session-level stream.
- `GET /v1/sessions/{session_id}/threads/{thread_id}/stream` is the session thread stream.

If the product shows a subagent's text as it is written, the client must read that subagent's own thread stream, because that is where its previews appear.

**Nothing depends on preview text.** Previews are a best-effort display aid. The authoritative record is always the buffered `agent.message`, the complete event emitted after the model request finishes. As a final check, disable preview handling in the client. The stream it receives should still be complete and correct.